`/litigation-legal:subpoena-triage` is a command in the litigation-legal plugin of Anthropic's Claude for Legal that triages a subpoena for scope, burden, privilege and plan. The same plugin includes `/litigation-legal:legal-hold`, which can issue, refresh, release or report on legal holds, and `/litigation-legal:oc-status`, which handles weekly status-request emails to outside counsel. The plugin's outputs are drafts for attorney review and do not replace a lawyer.